**Questions about token lifetimes in Claude Code self-hosted environment CI**

These answers apply to CI jobs that test Claude Code self-hosted environments, which are in public beta on Team and Enterprise plans and run cloud sessions on your own runner image.

**If the CLI refreshes my token, why does the login end?**
Only the short-lived access token is refreshed automatically. The refresh-token grant behind it has a 30-day cap counted from the initial login, so on a long-lived CI host you repeat `claude auth login` interactively ahead of the login's earliest end date.

**Can a one-year token avoid that?**
No. `claude setup-token` does mint a token valid for one year, but it is for inference only. Controlling cloud sessions takes the `user:sessions:claude_code` scope, which the server limits to 30 days.

**What should ephemeral CI runners use?**
No long-lived CI token exists for them today. Run `claude -p` from a long-lived CI host instead.

**Is there an identity that isn't tied to a person?**
Ask your Anthropic account team if you need a machine-identity path that isn't bound to a human account.

**How do I get the token for creating and deleting environments through the API?**
That admin token, `$ADMIN_TOKEN`, is a claude.ai OAuth access token. Sign in with `claude auth login` using an account that holds an Owner role, then read the current access token from the place where Claude Code stored it.

**May I save that admin token for later runs?**
Don't store a copy. The CLI rotates the access token and the same 30-day grant cap applies, so read it fresh at each run.